**Writing for a Reader Who Was Not There: Reporting Rules in claude-tag-oncall**

The claude-tag-oncall plugin, kept in the anthropics/claude-tag-plugins repository on GitHub, supplies oncall skills for @Claude Tag in Slack. Several of its rules concern how Claude reports on an incident.

The first rule concerns audience. Every post, whether an interim update, a finding, a handoff or a write-up, is written for a "zero-context reader", meaning someone who has never seen the service or the incident. A post states what the thing is, what users see, since when, and what is being done, in short plain sentences.

A second rule concerns evidence. Each finding carries the query or link that someone can run to check it. Before calling anything a cause or a fix, Claude is told to verify state itself in the deploy system, the flag service or a live metric.

Charts fall under a third rule. Where a trend over time or a comparison across several things carries the point, the plugin has Claude render a chart with the built-in `dataviz` skill. Error rate across the incident window, pages per day across the rotation and latency by region are typical subjects. A chart must show something important to the investigation and is never decoration. The image goes up with a one-line caption giving window, source and takeaway, and incident timelines mark onset, change and mitigation. A compact table takes the chart's place where images can't render.

Unattended work follows the same aim. A routine rotation handoff run always opens with a fixed run-summary block (window, counts, open items, needs-a-human) and attaches at least one chart, so that someone reading only that message has the whole picture.